Tomás is a freelance social media manager with three restaurant clients. He found a marketing analytics add-on for Claude but hesitated, assuming he would have to already be a customer of the company behind it before he could try it.

For Supermetrics Marketing Analytics, a plugin in the Claude marketplace, that assumption does not hold according to its listing, which states: "No existing Supermetrics account needed." So Tomás, who has never signed up with Supermetrics, does not need a prior account with the company. He can go to the plugin's page at https://claude.com/marketplace/plugins/supermetrics-connector and choose "Add to Claude". The same listing describes the plugin as a way to query data, analyze performance and manage ad campaigns across 200+ platforms, and it names Instagram, TikTok and Google Business Profile among the supported ones.